A university alumni office has a spreadsheet of faculty profile links and wants a short bio written from each one. Nobody is waiting on the results, so the developer would like to submit them all as one bulk job. His worry is that bulk jobs cannot read live pages, which would mean downloading every profile himself first.

That step is unnecessary. The Message Batches API accepts the web fetch tool, which retrieves the full content of a webpage or PDF. He includes a `web_fetch` tool in the batch requests:

```json
{"type": "web_fetch_20250910", "name": "web_fetch", "max_uses": 5}
```

Each profile URL belongs in the user message of its request. Web fetch can only retrieve URLs that appeared earlier in the conversation, and a URL found only in the system prompt does not qualify. Web fetch calls in batches are priced the same as in regular Messages API requests.